**Q: I just installed the Zoom plugin for Claude, and I keep seeing bare numbers in RTMS messages. Is there one place that tells me what they all mean?**

Yes. The partner-built Zoom plugin in Anthropic's knowledge-work-plugins repository has an RTMS skill, and that skill includes `skills/rtms/references/data-types.md`. The file describes itself as a "Complete reference for all RTMS enums and constants."

Four of its tables map numbers to names:

- `RTMS_MESSAGE_TYPE` lists the kinds of message, each with its direction between client and server.
- `RTMS_EVENT_TYPE` lists events such as a participant joining or leaving.
- `RTMS_ZCC_VOICE_EVENT_TYPE` lists Zoom Contact Center voice events.
- `RTMS_STATUS_CODE` lists success and error codes.

Each enum has its own numbering, so check which one a number belongs to before looking it up.